The Remove Plugin Installation Setting endpoint of the Claude API, `DELETE /v1/organizations/plugins/{plugin_id}/installation_settings/{target}`, acts on organization-owned Plugins only. When the `plugin_id` in the path refers to a member-owned Plugin, the response is 404, the same status returned for a target that holds no setting of its own. The endpoint is part of the Plugins API, which is limited to Claude Enterprise organizations.